Priya builds small automation scripts for a veterinary clinic and has been running them on the monthly API credits that she claimed with her Claude Max plan. She is now getting that plan refunded and wonders whether her scripts will lose their funding overnight, or whether the leftover balance will come back as cash.

Neither happens. When a Claude Max, Ultra or Team plan on which monthly API credits were claimed is refunded, new credits stop arriving. The credits Priya already holds remain usable until they expire, so her scripts can keep drawing on them up to that point. Those credits can't be refunded, so she gains nothing by leaving them unspent. She should plan for the time when the existing balance is used up or expires, because the refunded plan won't add more.